**Q: Anthropic approved us to offer Enterprise Frontier Safeguards to our customers. I heard Access Transparency works differently then. Does that change things for all of our organizations?**

No, the change is confined to one place. Access Transparency records Anthropic personnel access to the data it covers. When a company offers Enterprise Frontier Safeguards (EFS, in beta) to its customers, different Access Transparency rules apply only in the organization that carries the customers' traffic. That holds whether you use Claude Platform, Claude Models on Google Cloud (Anthropic managed), or Claude Platform on AWS. Your other organizations aren't subject to those different rules. Your Anthropic account team can tell you which organizations and workspaces have Access Transparency.